Leila is an Owner of her design agency's Claude Team organization. A vendor sent the URL of its remote Model Context Protocol (MCP) server, and she wants it available to everyone as a custom connector. On Team and Enterprise plans she does this in organization settings:

1. Go to **Organization settings > Connectors** at claude.ai/admin-settings/connectors.
2. Select **Add** or **Add connector**, then the option that adds a custom connector. If asked for the connector type, choose **Web**.
3. Enter the server URL, and click **Continue** if the dialog shows it.
4. Check or enter the name, choose how people sign in, and enter any credentials the server needs. Keep options marked **Detected** unless the server's documentation says otherwise.
5. Click **Add**.

Custom connectors reach unverified services where Claude can perform actions, so she should review the security and privacy guidance first.